Summaries produced by `display: "summarized"` in the Claude API, which condense Claude's thinking to its key ideas, differ by model in two ways. The first is timing: some models stream the summary during the thinking, and others deliver it once the reasoning has ended. The second is level of detail: Claude Opus 4.6, Claude Sonnet 4.6, Claude Opus 4.5 and Claude Haiku 4.5 give opening lines that are more detailed than what follows.